Biomni, the biomedical AI agent built by Stanford researchers and powered by Claude, completed a wearable bioinformatics analysis in 35 minutes, according to Anthropic's customer case study. Human experts needed 3 weeks for the same kind of analysis. The case study describes the difference as 800x faster and lists it among Biomni's key results with Claude.